**I click through a lot of permission prompts in Claude Code. Before I switch to auto mode, is there any way to see whether it would actually help me?**

Run `/insights`. Claude Code 2.1.281, dated September 23, 2026, added an auto mode recommendation to that command, and it estimates how many permission prompts auto mode could have handled in your recent sessions. Auto mode uses a classifier to review actions, and the recommendation shows how much of your prompting it might have taken over. Two limits apply to the number: it is an estimate, and it is drawn from your recent sessions. The recommendation needs version 2.1.281 or later, which `claude --version` will confirm.